The binary relatedness example in the NIH/FDA protocol template of Anthropic's clinical-trial-protocol skill (anthropics/healthcare repository) defines two categories. An adverse event is "Related" if it is known to occur with the study intervention, if there is a reasonable possibility that the intervention caused it, or if there is a temporal relationship between intervention and event. Reasonable possibility means there is evidence to suggest a causal relationship. An event is "Not Related" if there is no reasonable possibility that administration caused it, no temporal relationship to event onset, or an alternate etiology has been established.